# Decision guide: where to get each cost number in Claude Managed Agents

Claude Managed Agents, called through `client.beta` in the Python SDK, offers several routes to a cost figure. In a multiagent session, the primary thread belongs to the orchestrator and each worker has a child thread.

**What did a run, or one thread of it, really cost?** Read `usage.list_cost`. The server calculates it as the token cost at public list rates and reports it on the session and on every thread. Each thread's `usage` is cumulative. Prefer this field over your own arithmetic for any bill that actually occurred.

**How did the orchestrator's individual model requests consume tokens?** Watch the session-level event feed for `span.model_request_end` events, which it carries for the primary thread.

**How did one worker's individual requests consume tokens?** Go to that worker thread's own event feed. The session-level feed does not relay workers' `span.model_request_end` events, so a per-request tally built from it leaves out all worker activity.

**What would the same workload have cost on another model?** No field holds this. A counterfactual, such as the whole team billed at all-frontier rates, takes a rate table from the pricing page with input, output and cache-read prices per million tokens, multiplied against each thread's token counts. Three caching rules apply in that calculation:

- A 5-minute cache write costs 1.25 times the model's input rate.
- A 1-hour cache write costs 2 times the input rate.
- A cache read costs the model's own cache-read rate, which differs between models and needs its own entry in the table.

The Claude Cookbook orchestrator-pattern notebook keeps its rate table for that single what-if and takes every real figure from `list_cost`.